**Worked example: outgrowing the Claude Science virtual machine on Windows**

Priya runs Claude Science analyses on a Windows PC with 32 GB of memory, using the Claude desktop app. Her code runs in the default virtual machine, which is separate from her other software and from files she hasn't added. It can use up to 4 processor cores. Since her PC has more than 16 GB and isn't an Arm PC, it gets up to 8 GB of memory rather than 4 GB. Windows on Arm PCs and Intel Macs always default to 4 GB.

Her dataset needs more. In a chat that uses her PC, she selects the **Compute** icon at the top right, picks her PC under **Remote compute**, chooses a higher **Memory limit** and **Processor limit**, and restarts the app. Her app is version 19.39161, the minimum for the Windows **Disk size** option, which goes up to 100 GB. She picks a size carefully, because the disk can't be shrunk later.

If this isn't enough, she can connect a server, lab machine or cluster, or connect to WSL (Windows Subsystem for Linux) for large files, large jobs or her NVIDIA GPU. Running code directly on the PC would offer her Windows software, all her cores or that GPU, but with less file protection. It needs app 19.28495 or later, Windows 11 24H2 or later with the November 2026 update, and, on Team and Enterprise plans, an Owner's permission.

She also describes her need to claude-science-feedback@anthropic.com, leaving out passwords, keys, patient data and unpublished results. Anthropic summarizes such email with Claude, shares it internally, and may use it to improve its products and safety models.